The `build-eval` grading sign-off, the point in the Claude API skill's eval workflow where grading is approved, takes place on `report.html`. That file is generated by the hillclimb report builder and is the deliverable of the tooling. A page written by hand, whether a chart, a diff view or a dashboard, takes over neither role. It is saved under a name of its own, never `report.html`, and links to the builder's page for what it does not show.